A developer at a furniture retailer is about to rewrite the prompt of a Claude-powered support bot. So far she has judged each change by skimming a few chats, and she has no number to compare against.

The `/claude-api build-eval` workflow in the claude-api skill builds an eval: input examples, a way to run the app on them, and a way to grade each output. By its handover step she holds four things: an input set she has reviewed, a grading method she has validated, a runnable script, and a baseline number.

The baseline is the score from a full run against the model she cares about, and the workflow produces it without waiting to be asked. If the pilot, the earlier trial run, already covered every case, its results are reused. Otherwise the full set is run at handover.